**Q: After an update, Claude Code won't start for a few of our people. We set `forceLoginOrgUUID`, and they're signed in under a different organization. What should they do?**

They should sign out and sign in again. Claude Code 2.1.354 (December 21, 2026) changed `forceLoginOrgUUID` so that, when it is combined with `forceRemoteSettingsRefresh`, some sessions with a login from another organization no longer start. Check whether your settings include that second option, because the change depends on it.

Each affected person runs these two commands in order:

```bash
claude auth logout
claude auth login
```